Context window sizes on Claude Models on Google Cloud (Anthropic managed) match those on the Claude API. This offering is the Claude API operated by Anthropic and reached through a Google Cloud project, with Google Cloud handling access and billing. It has no separate table of context limits: for any given Claude model, the limit listed in Anthropic's Context windows documentation is the one that applies.